**Do I have to create a workspace first and attach the bucket in a second request?**

One request is enough. In the Admin API, put the same `inference_data_privacy` settings that you'd use for an attach into the Create Workspace request: `safeguards_storage` of type `external` with your activated Cloud Storage bucket's `external_storage_id`, and `human_review` of type `disabled`. The new workspace has the bucket attached and uses Enterprise Frontier Safeguards (EFS, in beta), even if your organization has Legacy Zero Data Retention (ZDR).

Watch any automatic retry logic around this call. A response of `workspace_created_incomplete` means the workspace exists, so don't send the request again. An attach also doesn't take effect right away, so confirm that objects arrive before you send traffic that needs to be stored in the bucket.